Document synthesis was named by Anthropic on August 12, 2025 as a use case for the 1M token context window of Claude Sonnet 4. It covers processing extensive document sets, with legal contracts, research papers and technical specifications given as examples. Anthropic said developers could use it to analyze relationships across hundreds of documents while maintaining full context.